**Why project settings don't turn on Claude Code spell checking**

Enabling spell checking inside a project's `.claude/settings.json` has no effect in Claude Code, and the same goes for `.claude/settings.local.json`. To get misspelled words underlined in the prompt input, move the configuration to a location that counts: your user settings (`~/.claude/settings.json`), a file handed to `claude --settings`, or managed settings from your organization. Those three are the only places where Claude Code honors the `spellcheck` key.